# Questions from MCP SDK Maintainers About the Final Months Before a Release

**When are SDK betas due for a new Model Context Protocol (MCP) specification version?**
The SDK beta milestone falls 1.5 months before release. At that point Tier 1 SDKs publish betas supporting the frozen specification.

**Can the specification still change while a beta is being built?**
Yes, within limits. The beta milestone sits between soft freeze (2.5 months before release, when scope is fixed) and hard freeze (1 month before release). During that stretch, merges are confined to bug fixes, polish and clarifications inside the frozen scope. New features and substantial redesigns are moved to a later cycle.

**What can change in the last month?**
Only critical fixes can. After hard freeze, a change must address a critical security vulnerability, or a correctness or interoperability defect that blocks the release. Every such fix follows the critical fix procedure and needs a recorded vote in which more than half of the Core Maintainers approve.

**Where are the actual dates?**
Release managers post the exact milestone dates for each release at https://voting.modelcontextprotocol.io/p/releases when planning for that release starts. Intervals such as "1.5 months" are measured in calendar months.

**What arrives on release day?**
Along with the MCP specification itself come the release notes, implementation and migration guidance, and an SDK readiness summary.